**My understanding was that connectors in Claude only let it look things up in my tools. Can it actually do anything there?**

It can do both. An MCP connector links Claude to an external service, such as your files, your calendar, an issue tracker, or an internal API, so that Claude can read from the service and also act in it. Under the hood, each connector is a connection to an MCP server. The service runs that server, and the server is how Claude reaches it. So a connector to your issue tracker is more than a search window: Claude can take actions in the tracker through it as well as read what is there.